Configuration profiles, the named settings files read by the Anthropic SDK, appear twice in the SDK's five-step credential order. At step three, `ANTHROPIC_PROFILE` names a profile and the SDK loads `<config_dir>/configs/<name>.json`. At step five, the SDK uses the active profile, which it resolves from `<config_dir>/active_config` and otherwise takes to be a profile named `default`. The Workload Identity Federation environment variables lie between them at step four. A profile named in `ANTHROPIC_PROFILE` that is missing produces an error, and the later steps are not tried.